An operations coordinator at a furniture wholesaler spends part of each week moving information by hand between the company's business apps. She already works in Claude and wonders whether there is an add-on for it that deals with automating that kind of work and linking those apps together.

Workato is the entry that matches her question. It appears in the plugins section of the Claude marketplace, at claude.com/marketplace/plugins/workato, under the tagline "Automate workflows and connect your business apps." The tagline names both of her aims: automating workflows, meaning the repeated sequences of steps she now does manually, and connecting the apps involved.

To get it, she opens that marketplace page and selects the "Add to Claude" link, which opens in a new tab.